To see how Claude intends to approach a task before it carries anything out, a Claude Code user turns to plan mode, which puts the strategy up for review ahead of execution. Newcomers are taught this practice in Anthropic's one-hour introductory webinar, "Claude Code: Foundations".